The FreshBooks connector for Claude has six accounting tools whose names begin with `accounting__get_`:

- `accounting__get_client`
- `accounting__get_estimate`
- `accounting__get_expense`
- `accounting__get_invoice`
- `accounting__get_payment`
- `accounting__get_recurring_template`

Each name ends in a singular record type: client, estimate, expense, invoice, payment or recurring template. Like the rest of the connector, which is read-only, they do not make changes on the user's behalf.